The same wallet keeps drifting out of line, and a finance lead at a web3 startup is tired of patching it by hand. She would rather set up something that runs each day. The "⟳ Auto-fill" button on the dashboard from the tres-recon-gaps skill, in the TRES Finance plugin for Claude Code, copies a one-line prompt asking Claude to create a gap-fill rule with a daily interval:

```
Please create an auto gap-fill rule for wallet "<name>" (<short-address>), asset <symbol> on <platform>, with a daily interval.
```

The template names the wallet, its short address, the asset symbol and the platform. Unlike the Plug prompt for a one-time fix, it includes no direction or amount. It is fully self-contained, so she pastes it into the Claude chat and Claude handles the rest.